**Q: I'd like to match a federated login attempt in Claude's compliance log to a specific token our identity provider issued. Does the log keep anything about the token?**

Yes. A `platform_federated_authentication` activity in the Claude Compliance API feed (`GET /v1/compliance/activities`) can include `event_data.oidc_token`, an object describing the OIDC token that the caller presented. It has two fields. `claims` is a map holding the verified claims from the token. `jti` is the token's unique identifier, taken from its `jti` claim.

For matching one attempt to one token, `jti` is the field to compare. The `oidc_token` object is optional and nullable, and so are `claims` and `jti`, so some activities may not carry a value to match on.